**`--format="value(name)"` and the CMEK key resource name**

`--format="value(name)"` makes `gcloud kms keys describe` return a Google Cloud KMS key's full resource name, the value Claude needs when the key is added for customer-managed encryption keys (CMEK).

```bash
gcloud kms keys describe <your-key-name> \
  --project=<your-project-id> \
  --location=<region> \
  --keyring=<your-keyring-name> \
  --format="value(name)"
```

The output follows this pattern:

```text
projects/<your-project-id>/locations/<region>/keyRings/<your-keyring-name>/cryptoKeys/<your-key-name>
```